Which hooks fire in a Claude Code cloud session depends on who hosts the environment. On your organization's own compute (a self-hosted environment), the set includes hooks the operator seeded from `~/.claude/` on the runner host; hooks in the runner image's managed settings file run too when Claude Code counts that file among the managed sources it applies. On Anthropic's hosting, organization-wide hooks arrive through server-managed settings, with the exception of sessions that never get those settings, such as Claude Tag sessions.